**A transcript that shows up as one block of text**

Transcripts in the full hill-climbing viewer (`build-report.mjs`) ought to appear as separate cards, one per turn, and a single blob of text fails that expectation. The lite report (`build-report-lite.mjs`) links to trace files, so the equivalent test is to follow a link and look for a JSON list whose entries are `{role, content}` turns. Inspecting one transcript or trace this way is the trace-format spot-check in the claude-api skill's `/claude-api hillclimb` eval loop.